**I just added automatic caching to a Claude API app, but my old code still puts a `cache_control` marker on the very last block. Is that harmless?**

That depends on the TTL, the lifetime of the cache entry. Automatic caching, set through the request's top-level `cache_control` field, targets the last cacheable block, which your old marker already occupies.

- If both use the same TTL, the request succeeds and automatic caching is a no-op, because the explicit marker is doing the work.
- If the TTLs differ, the API returns a 400.

Both default to 5 minutes, so the error appears when only one side sets `ttl: "1h"`, for example a 1-hour top-level field over a default last-block marker. Make the two values match, or delete the marker on the last block.